**Why the rulebook comes before the gap inventory**

A team cannot list the code that needs refactoring until it knows what its default translation rules already handle. For that reason, Anthropic's July 2026 guide to large code migrations with Claude Code requires the rulebook (how to translate the code) to precede the gap inventory (the places needing refactoring instead of plain translation), and it checks the pair in a joint audit. A third item, the dependency map, determines the order of the implementation workstreams. Producing these three things is step 1 of the six-step process.